# What the `phone:write:admin` Scope Covers in Zoom Phone

The Zoom plugin for Claude, kept at partner-built/zoom-plugin in the anthropics/knowledge-work-plugins repository, includes a reference of Zoom's classic OAuth scopes in its oauth skill. Each entry gives a scope name, a one-line description of the access it grants, and the APIs associated with it. The entry for `phone:write:admin` describes the scope as viewing and managing all users' phone information, and its long API list can be studied in three groups.

The first group acts on users. It includes assigning a phone number to a user, updating a user's calling plan, updating a user's profile settings, updating multiple users' properties in batch, posting an SMS message, uploading a fax file and deleting a user's call history.

Call routing forms the second group. An app can add or update an auto receptionist and update auto receptionist IVR, while the delete API applies to non-primary auto receptionists. The group also holds updating call queue details, deleting a call queue, and adding or deleting group call pickup objects.

The third group concerns devices and sites. Here the reference lists syncing deskphones, adding and updating firmware update rules, updating a device's provision template, adding a Zoom Room to Zoom Phone, assigning phone numbers and calling plans to common areas, and adding an emergency service location.

Some APIs appear under more than one scope. Delete a user's call history is also associated with `phone_call_log:write`, which covers the user's own call log information, and with `phone_call_log:write:admin`, which covers all users' call log information. Those two scopes carry an identical pair of APIs: Delete a user's call log and Delete a user's call history.